**Skills in the Knock plugin**

The Knock plugin for Claude, which is for building notifications with Knock, includes seven skills:

- knock-cli
- knock-in-app-ui
- knock-lifecycle-opportunities
- knock-migrate-to-knock
- knock-notification-best-practices
- knock-product-messaging-strategy
- knock-setup

Its listing in the claude.com plugin marketplace shows these skills under "What's included," next to an MCP connection named Knock that connects to mcp.knock.app.